**Pointers such as "already shown above" in Claude search results**

A pointer is a short note, like "already shown above", that stands in for a repeated passage in a search result. When deduplicating search results for a Claude API application, do not swap repeats for pointers. The risk is that the model may search again or drop facts that it needed. Print each passage once within the result, tagged with the queries that returned it. Results from earlier turns of the conversation should be left as they are.